**The `inject` method for requests made without the SDK**

The `inject` method of OpenTelemetry's `TraceContextPropagator` class serves PHP code that talks to the Claude API without the Anthropic PHP SDK, whether over raw HTTP or through another client. It takes the request headers and adds the trace context of the currently active span, meaning the information that identifies the trace the request belongs to. With that context in the headers, Claude API spans connect to the application's own traces.

```php
use OpenTelemetry\API\Trace\Propagation\TraceContextPropagator;

TraceContextPropagator::getInstance()->inject($headers);
```